**Q: A colleague put the wrong response file in our EFS bucket on Amazon S3. I need it gone today. Is overwriting it or deleting it enough?**

Neither removes it right away. In a customer-owned Amazon S3 bucket for Enterprise Frontier Safeguards (EFS, in beta), a Safety Case file or team response that is expired, replaced, or deleted stays as an earlier version for another `ReviewExpiryDays` days. That setting (`review_expiry_days` in Terraform) defaults to 2,555, so with the default the old copy would linger for about 7 years. To remove the file at once, delete all its versions. Summaries are the exception to the long wait: their earlier versions last at most 3 days.